**Combining two tools behind one query engine**

Once a summary tool and a vector tool exist, each a LlamaIndex `QueryEngineTool` around a query engine, they can be placed behind a single object that sends every query to one of them. The Claude Cookbook's Python notebook on routing with Claude, published March 1, 2024, lists the summary tool first and the vector tool second under `query_engine_tools`. It supplies a default `LLMSingleSelector` as the `selector`. Both arguments go to the `RouterQueryEngine` constructor, and the two classes come from different modules:

```python
from llama_index.core.selectors.llm_selectors import LLMSingleSelector
from llama_index.core.query_engine.router_query_engine import RouterQueryEngine

query_engine = RouterQueryEngine(
    selector=LLMSingleSelector.from_defaults(),
    query_engine_tools=[summary_tool, vector_tool],
)
```